Suppose you want to know how many tokens a PDF summary request will take before sending it to Claude. In Python, turn the file's bytes into a base64 string and build a user message with two blocks: the document, whose media type is `application/pdf`, and the instruction.

```python
import base64

with open("/path/to/document.pdf", "rb") as pdf_file:
    pdf_base64 = base64.standard_b64encode(pdf_file.read()).decode("utf-8")

content = [
    {"type": "document", "source": {"type": "base64", "media_type": "application/pdf", "data": pdf_base64}},
    {"type": "text", "text": "Please summarize this document."},
]

response = anthropic.Anthropic().messages.count_tokens(
    model="claude-opus-5-6",
    messages=[{"role": "user", "content": content}],
)
```

Passing that message to the token counting method, `messages.count_tokens`, yields an `input_tokens` figure for the whole request.